The platform team at a game studio uses Claude Code's built-in security check, but some of its findings don't apply to how the studio builds software. Lena, who looks after developer tooling, wants the check to follow the studio's own guidance on what to ignore.

The check is the `/security-review` slash command, which reviews all pending changes. Its default form is designed to work well in most cases, and it can also be customized for specific security needs in two steps:

1. Copy `security-review.md` from `.claude/commands/` in the anthropics/claude-code-security-review repository into the project's own `.claude/commands/` folder.
2. Edit that copy of `security-review.md` to change the security analysis.

One example of an edit fits Lena's goal: adding organization-specific directions to the false positive filtering instructions, the part that governs which low-impact or likely mistaken findings are left out.